**Q: I assumed that once a script starts running, everything inside it is already authorized. Is that right for Managed Agents?**

That assumption is wrong. In Claude Managed Agents (beta), async tools let the agent call tools from scripts, and permission policies apply to each call that a script makes. Starting the script grants nothing to the calls inside it. When one of those calls needs confirmation, it does not start until you allow it.

Custom tools put one job on your side: hold the call in your client until you allow it. Also keep in mind how narrow the hold is. It covers that single call, and only code that needs the call's result has to wait, so the rest of the session can keep moving.